# Decision guide: can a file transfer be matched by digest or host?

The Claude Compliance API activity feed (`GET /v1/compliance/activities`) records files moving between Claude and connectors (MCP servers). Exports appear as `claude_file_exported` and downloads from a connector as `claude_file_imported`. Whether a record includes a digest or a host depends on three questions.

**Does the organization have a customer-managed key?** If it does, plan on neither. On exports, `file_sha256` and `destination_origin` are not set. On imports, `file_sha256` and `source_origin` are null.

**Is it an export, and where did it go?** `file_sha256` and `destination_origin` are set when `export_destination` is "connector". The digest is SHA-256 over the exported file's bytes, written in lowercase hex. It lets an auditor match the event to a copy of the file, and the file itself is never recorded.

**Is it an import, and did it arrive whole?** The import's `file_sha256`, a lowercase-hex SHA-256 digest of the contents, is null when the file was downloaded in parts or when the download didn't finish.

| Field | Activity | With a customer-managed key |
|---|---|---|
| `file_sha256` | export | not set |
| `destination_origin` | export | not set |
| `file_sha256` | import | null |
| `source_origin` | import | null |

Both origin fields stop at scheme, host and port, with no path or query, and both hide a host that could contain a key or token. In `destination_origin`, such a host becomes the connector's listed upload host that it matched (for example "*.example.com"), or "credential-redacted.invalid" when the listed host could contain a key or token too, and the scheme and port are kept. In `source_origin`, it appears as its match in the connector's host list or as "credential-redacted.invalid". A comparison against literal hostnames has to allow for those substitutes.